The system prompt of a Claude Agent SDK research agent specializes its behavior. It can encode research standards, preferred sources, citation format or output structure. Domains have their own requirements: financial analysis, for instance, needs different rigor than a tech news summary. In Python the prompt is passed through `ClaudeAgentOptions`:

```python
ClaudeAgentOptions(
    system_prompt="""You are a research agent specialized in AI.
When providing research findings:
- Always include source URLs as citations""",
    allowed_tools=["WebSearch"],
)
```